**Worked example: which model answers in Claude's voice mode**

Anthropic announced a beta update on July 23, 2026 that brought Claude Opus and Claude Sonnet to Claude's voice mode alongside Claude Haiku. The same update let voice mode use connected tools and speak many more languages. The following case traces how the model is chosen and changed during a spoken conversation.

Consider a user on a paid Claude plan.

1. She types a question in text chat with Claude Opus selected, and this is her most recent text conversation.
2. Later she opens voice mode. It begins on Claude Opus, because voice mode picks up whichever model she last used in text chat.
3. Partway through the conversation she decides to continue with Claude Sonnet. She opens the model picker, which is the control for selecting a Claude model, and chooses it. Voice mode allows this switch mid-conversation.
4. She can return to the picker and select Claude Haiku or go back to Claude Opus in the same way.

Two separate rules are at work here. The opening model is inherited from text chat, and any later change comes from the model picker.

The user's plan is a condition of the example. Claude Opus and Claude Sonnet are available in voice mode only on paid plans, so steps 3 and 4 do not apply on the Free plan, where the included model is Claude Haiku.